**How to delete a project document with the Claude Compliance API**

Deletion is one of three operations that the Claude Compliance API offers under `/v1/compliance/apps/projects/documents/{document_id}`. The other two get a document's content and get its metadata. The steps below cover the delete operation and the reading of its response.

1. **Send the request.** The "Delete project document" endpoint deletes a project document for compliance purposes. Put the document's identifier in the path and use the `DELETE` method:

   ```
   DELETE /v1/compliance/apps/projects/documents/{document_id}
   ```

2. **Check `type`.** The response is a `DocumentDeleteResponse` object. Its `type` field is a constant string that confirms the deletion, and its value is `"claude_project_document_deleted"`.

3. **Read the deleted document's ID.** The field `claude_project_document_id` holds the ID of the project document that was deleted.

4. **Avoid the deprecated field.** The object also contains `id`, which is deprecated. Use `claude_project_document_id` in its place. Nothing is lost by switching, because `id` always has the same value.

The response has this shape, with a placeholder standing in for the real identifier:

```json
{
  "type": "claude_project_document_deleted",
  "claude_project_document_id": "<deleted document ID>",
  "id": "<deleted document ID>"
}
```

Code that currently reads `id` from this object and code that reads `claude_project_document_id` receive the same string, so moving off the deprecated field means changing only the field name.